**Q: `email_updates_from_anthropic_enabled` shows `previous_value: null`. Was it off before?**

It was on. In the Claude Compliance API, this entry type records a change to the organization's "Email updates from Anthropic" setting, and it sits in the `updates` array of a `ClaudeOrganizationSettingsUpdated` activity from `GET /v1/compliance/activities`. A null `previous_value` tells you the setting had not been set for the organization, so the default applied, and that default is on.

```json
{
  "type": "email_updates_from_anthropic_enabled",
  "current_value": false,
  "previous_value": null
}
```

Read this example as a move from the default (on) to off. Code that converts the null to `false` would wrongly report that nothing changed.